**Sessions that slipped past the block**

Fatima administers laptops for a mapping company. She made a working sandbox mandatory for Claude Desktop sessions over SSH, and now wants a list of sessions that started under that requirement but run without a confirmed sandbox.

She set `sshHostSandboxUnavailable` to `refuse`, which stops sessions on hosts where the policy's sandbox can't start. With `otlpEndpoint` set and `otlpDesktopLogLevel` not `off`, a failed sandbox check sends `desktop_ssh_sandbox_check_failed` to her collector. Its `refuse_set` attribute is `true` when Claude Desktop sent the `refuse` requirement with the session's start, so filtering on it produces her list.

Otherwise the attribute is absent. That includes a session through a launcher on the host that locates Claude Code, and a process that started before she set the key. Those sessions won't match the filter, so she should also read the events that lack `refuse_set`.